As long as an organization's Workspace Policy names an External Key among its allowed keys, that key can be neither deleted nor reconfigured. A call to `DELETE /v1/organizations/external_keys/{external_key_id}`, the Claude API's Delete External Key endpoint, fails in that situation with HTTP status 400. The body identifies the cause through `error.details.error_code`, which is set to `external_key_in_workspace_policy`.